**Question:** I use Claude Code in VS Code and keep dropping to the terminal whenever an MCP server disconnects or needs a login. Can I handle that inside the editor?

**Answer:** Yes. Claude Code 2.1.70 (March 6, 2026) added a native dialog in VS Code for managing MCP (Model Context Protocol) servers. Type `/mcp` in the chat panel to open it. From there you can enable or disable servers, reconnect them and manage OAuth authentication, all without the terminal.

Two other VS Code features arrived in that release. A spark icon in the activity bar listed all your Claude Code sessions and opened them as full editors. Plans also got a full markdown document view, where you could add comments to give feedback.